**Parsing only the blocks that were tool calls (Python)**

Every content block in a Claude stream can produce start, delta and stop events, yet only tool calls have JSON input to parse. A manual accumulator in the Anthropic Python SDK filters each stage and files strings by block index, catching `json.JSONDecodeError` because the text may be invalid. The membership test `event.index in tool_inputs` is what skips other blocks at the stop event.

```python
tool_inputs: dict[int, str] = {}  # defined before client.messages.stream(...)

for event in stream:
    match event.type:
        case "content_block_start" if event.content_block.type == "tool_use":
            tool_inputs[event.index] = ""
        case "content_block_delta" if event.delta.type == "input_json_delta":
            tool_inputs[event.index] += event.delta.partial_json
        case "content_block_stop" if event.index in tool_inputs:
            try:
                parsed = json.loads(tool_inputs[event.index])
            except json.JSONDecodeError:
                print("Invalid tool input")
            else:
                print(parsed)
```